**Settings that `max_tokens: 0` cannot be combined with**

`max_tokens: 0` turns a Claude Messages API call into a cache pre-warm request, which writes the prompt cache and generates nothing. The API rejects such a request with an `invalid_request_error` when any of these is set:

* `stream: true`
* extended thinking (`thinking.type: "enabled"`)
* structured outputs (`output_config.format`)
* `tool_choice` of `{"type": "tool", ...}` or `{"type": "any"}`

Each of these settings implies output, and a zero-token budget cannot produce it.